**Q: We run Claude Desktop through Amazon Bedrock, and Auto is grayed out in the Code tab with Sonnet 4.6. I assume auto mode is Anthropic API only?**

It isn't. With a third-party provider such as Amazon Bedrock, Microsoft Foundry, or Google Cloud's Agent Platform (formerly Vertex AI), the Auto permission mode is available for the same models as on the Anthropic API: Claude Opus 4.6 or later, Sonnet 4.6 or later, Haiku 5.5, or a Fable model.

Those providers add one condition: Opus 4.6 and Sonnet 4.6 also require Claude Desktop v6.28899.2 or later. When **Auto** is grayed out with `Not available for the selected model` while Opus 4.6 or Sonnet 4.6 is selected, check your Desktop version and update Desktop.